A game studio has an agent prepare localized dialogue, and the build script needs the resulting file on local disk. So far the developer has asked the agent to print the whole text in its reply and then scraped it from the chat.

Claude Managed Agents, a beta API, lets code fetch a session's file by ID. With the Ruby SDK, the script lists the session's files, downloads one with `client.beta.files.download`, and writes the content out:

```ruby
files = client.beta.files.list(scope_id: "sesn_abc123", betas: ["managed-agents-2026-04-01"])
content = client.beta.files.download(files.data[0].id)
File.binwrite("output.txt", content.read)
```

The listing takes the session ID as `scope_id` along with the `managed-agents-2026-04-01` beta. `download` receives the file ID, here that of the first entry. Calling `read` on the returned object gives the content, and Ruby's `File.binwrite` saves it as `output.txt`.